**How a stream ends after an unfinished strict tool call**

A streamed strict tool call (`strict: true`, which makes inputs follow the tool's JSON Schema) can end unfinished in the Claude API, leaving its `tool_use` block open without a `content_block_stop` event. The stream then ends in one of three ways: with `stop_reason: "schema_enforcement_failed"`, with an early stop such as `max_tokens`, or with an `error` event. Don't send the open block back in your next request.